"How we Claude Code", the workshop that Thariq Shihipar of Anthropic was listed to lead at Code w/ Claude 2026 San Francisco, included a direct comparison. After configuring a real repo, attendees were to run one task twice: once with stock Claude Code and once with the tuned setup. Here "tuned" meant the repo had been given project context files, custom commands, hooks, and subagents. Anthropic's description told participants they would "see the difference for yourself."